**Does an MCP group have to meet every week? I saw a schedule in the charter template.**

That schedule is only an example. Under SEP-2149, the Final MCP governance proposal created 2025-01-15, the Operations section of a charter documents the group's current meeting approach, and there is no fixed cadence requirement. The example shows two meetings:

| Meeting | Frequency | Duration | Purpose |
| - | - | - | - |
| Working Session | Weekly/Biweekly | 60 min | Technical discussion, proposal review |
| Office Hours | Monthly | 30 min | Open Q&A for newcomers and observers |

Meeting requirements and communication channels are defined separately in the SEP's governance rules, Sections 1.6 and 1.7.